**Three duties of a Zoom Video SDK web app beyond joining**

A user who enters a Zoom Video SDK session that is already running needs the app to render the existing participants' videos manually. Participant video in general depends on event listeners that the app registers, because these web apps are event-driven. A join can also fail, and the app should deal with such errors gracefully. These three requirements are listed as "Mid-session join", "Event-driven" and "Error handling" among the key points of the session join pattern in the Zoom plugin, part of the anthropics/knowledge-work-plugins GitHub repository.